While building a weather-alert bot for farmers, a Rust developer hits behavior in the `anthropic` crate that looks like a bug. He has patched around it locally and complained in his team chat, where nobody who works on the library will see it. He also has an idea for a small improvement and no sense of where to send it.

Both belong on GitHub. The Anthropic Rust SDK's repository is `anthropics/anthropic-sdk-rust`, at https://github.com/anthropics/anthropic-sdk-rust. Bug reports, suggestions and questions all go there as issues, opened at https://github.com/anthropics/anthropic-sdk-rust/issues.

To gather detail for his report, he can use the SDK's logging, which goes through the `tracing` crate. He adds a subscriber such as `tracing_subscriber::fmt::init()` and runs the bot with `RUST_LOG=anthropic=debug`, which shows each request and response. The SDK is in beta.